An IT administrator at a logistics firm looks after several text-only Model Context Protocol (MCP) servers and the internal client that connects to them. She hears that servers can now deliver interactive interfaces, and asks whether she must schedule upgrades to keep everything running.

No upgrade is needed for that. MCP Apps, defined in SEP-1865 (created 2025-11-21, Final), is an optional extension to the core protocol, and existing implementations continue working without changes. It must be explicitly negotiated between a client and a server through the extension capabilities mechanism.

She can leave the current servers and client untouched. If the dispatch team later wants an interactive route view, that server and its client would add support for MCP Apps and negotiate it. The SEP is a historical record, so such work should follow the current specification.